Delete Session, the beta Claude API endpoint at `DELETE /v1/sessions/{session_id}`, answers a successful call with HTTP status 200 and a small JSON body confirming that the Managed Agents session was permanently deleted. In the body below, `id` and `session_id` carry the same session ID. The `id` field is deprecated, and `session_id` is its replacement.

```json
{
  "id": "sesn_011CZkZAtmR3yMPDzynEDxu7",
  "session_id": "sesn_011CZkZAtmR3yMPDzynEDxu7",
  "type": "session_deleted"
}
```